**The three stages of a `user.interrupt`**

A `user.interrupt` sent with a follow-up `user.message` to a Claude Managed Agents (beta) session plays out in a fixed order:

1. The agent applies the interrupt. Any model response underway stops immediately, though running tool calls can make this stage last longer.
2. `user.interrupt` appears on the event stream, and `session.status_idle` ends the interrupted turn.
3. The queued `user.message` opens the next turn.

Stage 2 has an exception. When workflow runs are open, a run that's running can keep the session `running`, so `session.status_idle` might not arrive.